`mcpScheduledTaskApprovalLifetimeDays` puts a time limit on standing approvals for scheduled tasks in Claude Desktop on 3P (2.7032.0 or later), but some approvals fall outside it. Folder access, browser, and other built-in tool approvals never expire. Neither do the account-wide **Always allow** and **Allow for all tasks** grants in the Claude tab, which `mcpPersistentAlwaysAllowEnabled` affects instead. One effect remains: while the lifetime key is set, scheduled runs don't use an **Allow for all tasks** approval for a plugin's own server or for a write tool of the built-in Microsoft 365 connector.